Dispatchers at a trucking firm hate staring at a silent screen while an agent reworks tomorrow's routes. So the developer, building on Claude Opus 4.6, made the agent post a line such as "still checking depots" at fixed points, whether or not it had news.

This workaround is a forced status message, and it's due for replacement when the agent moves to Claude Opus 5.6. The migration checklist says to replace forced status messages with progress updates. It lists that step for Messages API code written for Claude Opus 4.6, Claude Opus 4.5 or Claude Opus 4.1.

A neighboring step concerns what dispatchers can see. An app coming from these models that shows thinking or the text between tool calls should ask for summaries with `display`. The SDK spelling is `display_` in Ruby and `Display` in C# and Go.